# Decision Guide: Modeling a SaaS Company or a Retailer in Task 2

This guide covers Task 2 (Financial Modeling) of the initiating-coverage skill in Anthropic's anthropics/financial-services repository, which lists special modeling considerations by company type.

**Is the company high-growth tech or SaaS (software as a service)?** If so, the model should focus on growth in annual recurring revenue (ARR) and on net retention. It is built by product line and by geography. Further considerations are heavy spending on research and development (R&D) and on sales and marketing (S&M), the timeline for the path to profitability, and unit economics expressed as LTV/CAC, which sets customer lifetime value against customer acquisition cost.

**Is it an e-commerce or retail business?** In that case revenue is considered by product category and by channel. The list continues with inventory turns and working capital, fulfillment costs, and customer acquisition.

**Does the retailer operate stores?** Store count and comp (comparable) store growth are marked "if applicable," so they depend on the business being modeled.

**How is the finished model judged?** The skill gives one list of success criteria for a financial model. Among them:

- A change to an assumption updates the model, which the skill calls being fully dynamic.
- The balance sheet and the cash flows balance properly.
- The model is auditable and easy to follow.
- Proper free cash flow (FCF) calculations support valuation analysis.

The repository's README describes models of this kind as drafts for review by a qualified professional and says they are not investment advice.